A backend developer has accumulated a long list of services connected to Claude, yet a typical debugging chat touches only one or two. His workaround has been to disconnect the rest beforehand and reconnect them later.

Claude's **On demand** mode replaces that chore. It belongs to the Tool access setting, which determines when connectors (connected services) enter a conversation. Under On demand, no connector is loaded until Claude searches for the right one based on the request. Claude finds the most relevant connectors and loads only those.

He should expect one trade-off: Claude may take an extra step to locate the right connector before using it. To turn the mode on, he clicks "+" in the lower left corner of the chat, mouses over "Connectors," then "Tool access," and selects On demand. The choice applies to that conversation only.